A file ending in `.mcpb` has arrived from the IT developer at Lucia's accounting office, with a one-line note saying it connects Claude to the internal handbook. Lucia has Claude Desktop on her Windows PC and no idea what to do with the attachment.

The file is an MCP Bundle, a zip archive containing a local MCP server and its manifest, and Claude Desktop on macOS or Windows installs it much as a browser installs an extension. She has three ways to do it:

- Double-click the `.mcpb` file.
- Drag and drop the `.mcpb` file into the Claude Desktop window.
- In Claude Desktop, go to **Settings > Extensions > Advanced settings > Install Extension…** and select the file.

Lucia saves the attachment and drags it into the open window. An installation UI appears, where she reviews the details and permissions and completes the install.